Trying an Anthropic sample mod in Claude Code for a single session takes two steps. Mods are plugins that change how Claude Code looks and behaves, and a sample runs with your permissions, so keep that in mind before loading one. Step one is cloning the `claude-code-playground` repository. Step two is loading the chosen mod's directory for that session, which is done with `--plugin-dir`.